**`cleanupPeriodDays` in the sign-in managed settings file on Windows**

`cleanupPeriodDays` is the key that carries a retention period in Claude Code's managed settings. It matters on Windows when an administrator deploys the small managed settings file that requires developers to sign in to the organization. If a retention period was set under `HKCU`, add it to that file as `cleanupPeriodDays`, because Claude Code ignores `HKCU` once the computer has managed settings.